**Am I right that in the Zoom plugin's Unity Video SDK example, audio and video are started with their own separate calls rather than as part of the join call?**

That's correct. The Unity Session Join Pattern, found in the video-sdk skill of the Zoom plugin for Claude in the anthropics/knowledge-work-plugins repository, starts media through helper objects that the `zoomSdk` object returns. Both calls come after `JoinSession`:

```csharp
zoomSdk.JoinSession(sessionName, userName, token);

zoomSdk.GetAudioHelper().StartAudio();
zoomSdk.GetVideoHelper().StartVideo();
```

`GetAudioHelper()` returns the helper on which `StartAudio()` starts audio, and `GetVideoHelper()` returns the helper on which `StartVideo()` starts video. The example starts audio first and video second, and neither call takes an argument there.